Stale-edit errors were the target of a warning added to Claude Code's Bash tool on April 1, 2026, raised when a formatter or linter command alters a file that had already been read. Version 2.1.89 also removed a step: viewing a file with `cat` or `sed -n` through `Bash` became enough, without a prior `Read` call, to use `Edit` on it.